**How to write a pre-flight check for Claude Mythos 5.2 job settings (Python)**

A small validator can catch two configuration slips before a job is sent: a model ID meant for another platform, and a beta header attached to a model outside its supported list. The labels and function below are application code, not part of an Anthropic SDK.

```python
IDS = {
    "claude-api": "claude-mythos-5-2",
    "foundry": "claude-mythos-5-2",
    "google-managed": "claude-mythos-5-2",
    "google-anthropic-managed": "claude-mythos-5-2",
    "bedrock-runtime": "global.anthropic.claude-mythos-5-2",
}

def check_mythos_job(platform, model_id, beta_headers):
    problems = []
    if model_id != IDS[platform]:
        problems.append(f"expected {IDS[platform]}")
    if "output-300k-2026-03-24" in beta_headers:
        problems.append("header does not list Claude Mythos 5.2")
    return problems
```

**Step 1: encode the IDs.** Four platforms share `claude-mythos-5-2`: the Claude API, Microsoft Foundry, and both the Google managed and Anthropic managed versions of Claude Models on Google Cloud. Amazon Bedrock (bedrock-runtime) expects `global.anthropic.claude-mythos-5-2`.

**Step 2: flag the long-output header.** `output-300k-2026-03-24` is a beta for the Message Batches API that raises output to as many as 300k tokens. It covers Claude Haiku 5.5; Claude Sonnet 4.6, 5 and 5.5; and Claude Opus 4.6, 4.7, 4.8, 5 and 5.5. Absent from that set are Claude Mythos 5.2, Claude Fable 5.2, Claude Opus 5.6 and Claude Sonnet 5.6, so a job migrated from Claude Opus 5.5 to any of those should have the header reviewed.

**Step 3: remember what the check cannot see.** A correct ID does not grant access. On all five platforms, Claude Mythos 5.2 is for verified organizations only.